**Q: Self-hosted Managed Agents mail setup: can I set the username without the password, or the other way round?**

No. On a self-hosted Claude Managed Agents server, the `mail.username` setting and the `CMA_MAIL__PASSWORD` environment variable come as a pair, so set both or neither. Each mismatch has its own message in the server log.

- `mail.username is set and the mail password is not` means the password is missing. Either set `CMA_MAIL__PASSWORD` or take `mail.username` out.
- `the CMA_MAIL__PASSWORD environment variable is set and mail.username is not` means the username is missing. Either add `mail.username` or remove the variable.

The `check-mail` command reports these too. Restart the server after you fix either one.